**`allowAllClaudeAiMcps` in Claude Code**

`allowAllClaudeAiMcps` is a Boolean that can be set only in managed settings. With `true`, Claude Code loads the claude.ai connectors it fetches itself alongside a deployed `managed-mcp.json`. The default is `false`: the deployed `managed-mcp.json` then takes exclusive control of MCP servers and suppresses those connectors. Users can't re-enable connectors that exclusive control suppressed.

```json
{
  "allowAllClaudeAiMcps": true
}
```